The ralph-loop Claude Code plugin's `hooks/stop-hook.sh` continues the loop by printing a JSON object built with `jq -n`. The `"decision": "block"` entry blocks the session exit, `"reason"` carries the prompt taken from the body of the state file, and `"systemMessage"` shows the new iteration number.

```bash
jq -n \
  --arg prompt "$PROMPT_TEXT" \
  --arg msg "🔄 Ralph iteration $NEXT_ITERATION" \
  '{
    "decision": "block",
    "reason": $prompt,
    "systemMessage": $msg
  }'
```